**Reply to a new colleague about the appliance-repair assistant**

You asked why your prototype on the Claude Messages API keeps being refused and how to restructure it. Here is what I would change.

You placed the retrieved manual pages in an assistant message, reasoning that the assistant "found" them. The API rejects that. A `search_result` block, the content block that gives Claude citable text with a `source` and `title`, may appear only in a user message, either at the top level or within a tool result.

You also put the wiring diagram inside a result's `content` array. That array supports text only, with no images or other media. The customer's photo of the broken dishwasher has an easy home, though: a user message can hold any content block, so the image block goes there with the `text` question, and top-level search results may sit beside both. Document blocks work likewise.

For the manuals themselves, I recommend the tool-based method, where Claude calls your custom search tool and receives `search_result` blocks in return. Which page matters depends on what the customer says during the chat, and real-time, dynamic retrieval is what this method is for. Have the tool send back just the most relevant pages so that the context does not overflow, and have it return an appropriate message when a search fails.

Your citations will stay coarse while each chapter is a single text block, because a citation returns the text of whole blocks. Cut a chapter at its logical seams:

```json
"content": [
  { "type": "text", "text": "Drain pump: Remove the lower panel first." },
  { "type": "text", "text": "Door latch: Check the strike plate alignment." }
]
```

With finer boundaries, a citation can cover the latch step without the pump step.